Out of habit, a developer baking an image for a knitting-pattern converter goes looking for an API key to give the Python client that starts inside each session's container. None is required.

In a self-hosted sandbox for Claude Managed Agents (beta), the SDK worker authenticates with the work item's secret, a credential that Anthropic issues for one session. The launcher supplies it in `ANTHROPIC_WORK_SECRET`, so the client is created empty:

```python
import asyncio
from anthropic import AsyncAnthropic
from anthropic.lib.environments import EnvironmentWorker

async def main() -> None:
    async with AsyncAnthropic() as client:
        worker = EnvironmentWorker(client, workdir="/workspace")
        await worker.handle_item()

asyncio.run(main())
```

Called with no arguments, `handle_item()` picks up the `ANTHROPIC_*` variables forwarded into the sandbox. Running on the secret alone takes Python SDK 1.5.0 or later. The API key and the environment key both stay outside the container.